**Q: My Claude Code mod just started using `$.state`. Do I need a types file now, and do I have to name it in the manifest?**

You need one. A mod requires a types file when it uses `$.state` or adds a namespace to the mods API. The file declares the mod's `PluginState` values and any namespace the mod adds.

Its location is `types/index.d.ts` unless the `types` field in the manifest, `.claude-plugin/plugin.json`, names another path. Whether you can omit that field depends on the version: leaving `types` out of the manifest requires Claude Code v2.1.299 or later. If your mod has to work on earlier versions, set `types` in the manifest explicitly.